Ask first whether the aim is to delegate coding tasks to Claude. If so, the agentic coding tool Claude Code is the fit. If the aim is an agent, ask who hosts it. An agent that runs in a process you operate yourself is built with the Claude Agent SDK, and an agent that runs in infrastructure managed by Anthropic belongs on Claude Managed Agents.